A data-cleaning product is getting a "run without a limit" option for its largest customers. The team's runbook needs the exact syntax for each client it supports, including the command line.

For a session in Claude Managed Agents (beta), a budget is removed by updating the session with `"budget": null`. Each SDK writes that null its own way:

| Client | Form |
| --- | --- |
| Python | `budget=None` |
| TypeScript | `budget: null` |
| Ruby | `budget: nil` |
| Go | `Budget: param.NullStruct[anthropic.BetaManagedAgentsBudgetLimitParam]()` |
| Java | `.budget(Optional.empty())` |
| C# | `Budget = null` |
| PHP | `requestOptions: ['extraBodyParams' => ['budget' => null]]` |
| CLI | `--budget null` |
| Rust | `.budget(Nullable::Null)` |

Work that paused when the session reached its cap resumes automatically. The runbook should carry a warning as well: removal is permanent, because a non-null `budget` is accepted only on a session that currently has one. The option is a one-time action for that session, with no way to restore the limit afterward.